A corporate secretary at an insurer has to assemble materials for next month's directors' meeting. Some drafts sit on her laptop, others are in Google Drive and Box, and the open tasks are tracked in Asana.

Claude Cowork is built for work spread out this way. It is a desktop application in which Claude completes multi-step projects across local files and connected apps. It can read and write local documents, call connected services such as Google Drive, Gmail, Box and Asana, and coordinate the steps across files and apps.

Anthropic's guide "Claude for the financial industry" names preparing a board packet as a project suited to Cowork, along with building a pitch book and reconciling a month-end close. Cowork runs in the Claude desktop app, so that is where she would set up the project.